A quarterly report at a furniture retailer counts how often staff revised security sign-offs in the company's Claude organization. Some October 2026 rows count as revisions, yet their old and new values are identical.

Those rows are legitimate. The report reads `org_security_control_attestation_updated` activities from the Compliance API's Activity Feed, which record changes to attestations (values saved for controls on the Security posture page). The `action` value `changed` means saved again with another value, and `renewed` means saved again with the same one. There is a dated exception: a `changed` activity with a `created_at` on or before October 23, 2026 (UTC) can also record a same-value save. Its `status` then equals `previous_status`.

```python
def is_real_revision(activity):
    return (activity.get("action") == "changed"
            and activity.get("status") != activity.get("previous_status"))
```

Filtering with this Python check keeps those same-value saves out of the count.